**Q: I'm new to this. My loop over the Claude API's skills list is supposed to stop at the end, and I was planning to look for a `has_more` flag. What does the response really look like?**

A List Skills (`GET /v1/skills`) response has two fields, and `has_more` is not one of them. The first, `data`, is an array of Skill objects. The second, `next_page`, is either a string or `null`.

Use `next_page` as your stopping condition. When it holds a string, that string is the token for the next page, and you pass it as the `page` query parameter in your next request. When it is `null`, no more results are available and the loop can end.